**Starting to send a user profile ID midway through a thread**

*Our create request has no `passthrough` user profile ID, since the visitor hasn't signed in yet. After sign-in we attach one. Will the Claude message thread accept that?*

No. On message threads (beta, header `message-threads-2026-08-12`), the API compares each continue request with the create request. Adding a `passthrough` user profile ID, changing it, or leaving it out returns a 404 error with the code `thread_not_found`. Send the same ID on all requests of a thread, or send it on none.

If the mismatch ever happens by accident, fix the ID and retry the continue request. Prefer that to a replay (resending the full conversation in a new create request), because a replay can lose earlier thinking blocks.